**The sourced outside-processing line: sample shape**

The sourced outside-processing line is what the `supplier-quote-request` skill in Claude for Manufacturing hands to `quote-build` after a bid is awarded on a quote-triggered event. The skill's bid-comparison reference gives this sample:

```
Outside processing — EH-RFQ-0912 line 1, black oxide
  Supplier: Example Finishing (VEND-5120), approved, single source
  Unit price: 3.10 USD at 50; 2.20 USD at 200 — bid SRC-2026-10-14-PN-4471-B-BO/VEND-5120/1, received 2026-10-22
  Tooling: none stated as required · Lead time: 5 working days from receipt of parts
  Valid until: 2026-12-21 · Awarded by Dana Whitfield, 2026-10-27
```

It lists the RFQ line and process, then the supplier with vendor ID, approval status and single-source flag. Next come the unit price and currency at each quantity break, the bid reference and received date, tooling, and lead time counted from a named event. The validity date, the person who awarded the bid and the award date close it.